Routing short document questions to `claude-haiku-5-5` and longer ones to `claude-opus-5-6` leaves passage-level references available on both paths. Those references come from the citations feature of the Claude Messages API, which every Claude model supports. No model has to be avoided or swapped out to keep them. Two limits lie elsewhere: citations are not available in Managed Agents, and their zero data retention eligibility has restrictions for Covered Models.